The head of back-office operations at a bank faces a growing queue of customer cases and routine service work. She wants AI help that sits inside the bank's daily processes, and she asks which kinds of work an existing product covers.

One answer is UST FinX, the banking offering from UST, a global digital transformation company that builds and runs technology for banks among other clients. According to the UST case study on claude.com, UST FinX embeds Claude-powered agents directly into bank operations.

The case study names three uses for those agents: intelligent case handling, servicing automation, and decision support. Her case queue relates to the first and her routine service work to the second. UST pairs Claude with human approval steps and audit controls in banking, as it does in its healthcare and telecom deployments.